Late in the month, a production service on the Claude Messages API starts getting HTTP 429 on its calls, and backing off changes nothing. One explanation is that the usage tier's monthly spend cap has been reached, in which case every retry fails until access resumes. To confirm it, look inside the error body: the Messages API sets `error.details.error_code` to `enforced_spend_limit_reached` for this condition.